An open-source maintainer publishes her whole repository as one Claude Code plugin, with `"source": "./"` in its marketplace entry. A hook calls a helper in the `vendor/tool` submodule, and she asks whether Claude Code will fetch just that one.

For a plugin at the marketplace root, Claude Code v2.1.295 or later takes every git submodule or none. It fetches all of them when any of these points into any submodule:

- a root component directory, such as `skills/`, `hooks/`, or `bin/`
- a path in the marketplace entry, in `plugin.json`, or in a config file such as `.mcp.json` or `hooks/hooks.json`
- a committed symbolic link
- a submodule's path written in a config file or in a file under a component directory

Her `hooks/hooks.json` mentions `vendor/tool`, so every submodule is fetched, unless the marketplace was added with `--sparse`.